A solo in-house lawyer at a startup asks for a drafted reply to a recurring inquiry and learns that no template exists for it. He would like to build one but does not know where to begin.

In that situation, the legal-response skill of Anthropic's Legal Productivity Plugin (knowledge-work-plugins repository) has Claude report that no template was found, offer to help create one, and provide a reasonable default response structure. If he accepts the offer, Claude follows the skill's Template Creation Guide, which has six steps:

1. Define the use case
2. Identify required elements
3. Define variables
4. Draft the template
5. Define escalation triggers, the situations that should not use the template
6. Add metadata, such as version number, last reviewed date, author and approver

Claude then presents the finished template for review and suggests saving the approved version to local settings for future use.